**Pointing Anthropic to one specific request from Python**

Timestamps and a pasted prompt are all that the maker of a crossword clue generator has on hand when she sits down to report a puzzling call to Anthropic. She wants something that names the exact request.

The request ID does that. Most methods of the Anthropic Python SDK, `client.messages.create()` among them, return an object with a `_request_id` property, which the SDK sets from the `request-id` response header:

```python
from anthropic import Anthropic

client = Anthropic()

message = client.messages.create(
    max_tokens=1024,
    messages=[{"role": "user", "content": "Write a clue for LANTERN."}],
    model="claude-opus-5-6",
)
print(message._request_id)  # for example, req_018EeWyXxfu5pfWkrYcMdjWG
```

Include this value when reporting a request to Anthropic. Saving it next to each generated clue keeps it available for a later report. Read it on the top-level object, since a nested object or a message built from a stream raises `AttributeError`.